A property management platform runs a sync job that sets which repositories Claude can write to from Slack. One morning a team lead reports that a repository she added by hand in claude.ai has disappeared after the job ran.

The cause is how the Claude Tag API (beta, Claude Enterprise organizations only) updates a Claude Tag Bundle, which gives Claude GitHub repository access wherever it is attached in Slack. A Bundle has a write access list, `repositories`, and a read-only list, `read_only_repositories`. An update replaces each list that is sent and keeps the other.

Every repository left out of a sent list is removed, including one added in claude.ai after the job read the list. The job sent `repositories` without the lead's entry, so it was dropped. The job never sent `read_only_repositories`, so that list was kept. To retain her repository, the job must include it in the list it sends.